**Q: So I'm a non-lawyer, the demand is drafted, and no attorney has seen it. What help does `/demand-draft` give me at that point?**

The skill, from Anthropic's litigation-legal plugin, generates a one-page brief to take to an attorney. It covers the counterparty and dispute, the demand and deadline, tone posture, FRE 408 or settlement-communication status, privilege and admission risks flagged in the pre-draft gate (the checks run before drafting), what could go wrong, and what to ask before sending.

To find a lawyer, it names your professional regulator's referral service as the fastest starting point: the state bar in the US, SRA/Bar Standards Board in England & Wales, the Law Society in Scotland, Northern Ireland, Ireland, Canada or Australia, or your jurisdiction's equivalent.